A theater company's box office vendor issues a new API key each season, and the lone developer already has a pipeline that picks it up. What he lacks is a way to pass the new key along so that Claude keeps answering seat questions in Slack.

The Claude Tag API fits. It can add, read, update and delete the credentials that Claude uses to call outside services through a Bundle, which is the Claude Tag object that holds them and is attached to Slack channels or workspaces. An organization's own systems, such as a pipeline or a secrets manager, can therefore add credentials and rotate their secrets. The API is in beta, with the beta header `experimental-claude-tag-2026-10-21`, and only Claude Enterprise organizations can use it. Changes need an Enterprise Admin API key with the `write:claude_tag` scope.